**For PHI on the Claude API, I thought we needed zero data retention first and HIPAA on top. Do we really need both?**

You need only one. If your organization handles protected health information (PHI), HIPAA readiness is the arrangement to use, and you do not also need zero data retention (ZDR).

The two take different approaches. Legacy ZDR is about not storing prompts or responses at rest after the API response is returned. HIPAA readiness doesn't require immediate deletion. It applies a broader set of privacy and security safeguards than ZDR: encryption, access controls, and audit logging that protect PHI throughout its lifecycle. It requires a signed Business Associate Agreement (BAA) and a HIPAA-enabled organization, and Anthropic's feature eligibility table shows which features each arrangement covers.